**If ideas start as a chat with Claude, what proves who proposed something and who approved it? I figured we'd need a separate sign-off log.**

Anthropic's AI-native SDLC playbook takes that evidence from version control. The governance evidence for capturing intent is the committed intent.md, the Markdown proto-spec for the idea. Its author, timestamp, and full revision history are logged in the Git history of the intent home, the shared location that holds these files.

Approval rests with the product owner. The accept or reject decision that sends an intent into Stage 2: Design is recorded as the merge of the file or as the closing review.